**We just bought Claude Enterprise seats and my VP wants numbers showing people actually use it. What counts as "good" usage?**

Anthropic's administrator guide for Claude Enterprise suggests three activity targets, each paired with a way to measure it. The first is weekly active users at 70% of licensed seats, tracked in the Admin Dashboard. The second is 25+ messages per user per week, measured with Usage Analytics. The third is feature adoption: 40% of active users working with Projects (which group conversations by topic, client or workflow) and Artifacts (documents, code, analyses and visualizations created within conversations), measured with Feature Analytics.

Watch the denominators when you report. The 70% figure is a share of licensed seats, whereas the 40% figure is a share of active users.